A developer runs a recipe-planning assistant that keeps a note about each household's tastes between conversations. One note now reads differently than it did last week, and she wants the sequence of changes to that note alone.

Claude Managed Agents already records this. In memory stores, a beta feature that carries agent knowledge across sessions, every mutation to a memory creates an immutable memory version. The version list returns a store's history newest first, and the `memory_id` argument narrows it to one memory. With the Python SDK, where `store` is the store and `mem` is the household's note:

```python
versions = client.beta.memory_stores.memory_versions.list(
    store.id,
    memory_id=mem.id,
)
for version in versions:
    print(f"{version.id}: {version.operation}")
```

Each entry carries an `id` and an `operation`. The most recent change prints at the top, so she reads downward to move back in time.